**Q: We tuned effort carefully on Claude Opus 5.5. Same level names on 5.6, so the tuning carries over?**

Don't count on it. When you move to Claude Opus 5.6 from an earlier model, retest your effort level, the setting that controls how many tokens Claude spends. A given level doesn't produce the same amount of thinking on Opus 5.6 as it does on Opus 5.5, even though both default to `medium`.

Teams coming from further back have a second change to watch. Claude Opus 5 and earlier Opus models that support effort default to `high`, so Opus 5.6's `medium` default is one level lower. Messages API code that never sets `output_config.effort` drops a level on migration.